**Q: New to this. I need Claude Code talking to Vertex AI in CI, where I can't click through a login wizard. Which environment variables do I set?**

Three variables connect Claude Code to Google Cloud's Agent Platform (formerly Vertex AI), once the API is enabled, model access is approved, and GCP credentials are in place. In Bash or Zsh:

```bash
export CLAUDE_CODE_USE_VERTEX=1
export CLOUD_ML_REGION=global
export ANTHROPIC_VERTEX_PROJECT_ID=YOUR-PROJECT-ID
```

The PowerShell form is:

```powershell
$env:CLAUDE_CODE_USE_VERTEX = "1"
$env:CLOUD_ML_REGION = "global"
$env:ANTHROPIC_VERTEX_PROJECT_ID = "YOUR-PROJECT-ID"
```

Replace `YOUR-PROJECT-ID` with your GCP project ID. If you route through a custom endpoint or gateway, the optional `ANTHROPIC_VERTEX_BASE_URL` overrides the endpoint URL, with a value like `https://aiplatform.googleapis.com/v1`.